Searching the repository for "sonnet" turns up three hits in a comic-shop inventory assistant: the main model, `claude-sonnet-5-6`, a model it consults for advice, and a backup model for when the first can't be used. The developer moving to Claude Opus 5.6 intends to change only the first.

All three need attention. The main ID becomes `claude-opus-5-6`, and any Sonnet model named as an advisor or as a fallback must be replaced. For the advisor tool, which is in beta, the API rejects Sonnet models, Haiku models and Opus models before Claude Opus 5.

Other parts are easier. Thinking and tool choice settings carry over from Claude Sonnet 5.6, and both models default to `medium` effort. What remains is checking the data retention requirement of Claude Opus 5.6 and budgeting for its higher input and output prices.